Rakuten's engineering teams shortened their delivery cycle with Claude Code, Anthropic's AI coding tool. Anthropic's case study on Rakuten reports that their average time to market for new features fell from 24 working days to 5 days, a reduction of 79%. Manoj Desai, Manager at Rakuten's AI Empowerment Section, said: "Our time to market has been significantly brought down because Claude Code gives us those super powers to make executions much, much faster."